**With Check files enabled, every file anyone gives to any Claude product goes through our Inference hooks server, right?**

No. File checks in Inference hooks are in beta, and they cover only some uploads on claude.ai, so don't treat them as a gate on every file in every Claude product.

Here is what **Check files** does for a Claude Enterprise organization: it enables the `file` hook event, which fires for a file that a file check covers, before that file is stored. The check runs on Anthropic's servers, like the other Inference hooks events, and asks your AI security server (the HTTPS service your organization or vendor operates) for an allow or deny verdict. With **Check files** off, the `file` event doesn't fire.